**Q: I thought the four Ds of AI Fluency were just a checklist of separate skills. Someone mentioned "loops" in the Claude Academy course for teachers. What are those?**

The course you heard about is Teaching AI Fluency, and it pairs the four Ds of the 4D AI Fluency Framework into two loops. Delegation goes with Diligence in the Delegation-Diligence loop, and Description goes with Discernment in the Description-Discernment loop. A stated learning outcome is that, by the end of the course, educators can teach these two loops as connected strategic and tactical processes. So a checklist of four isolated items misses what the course prepares you to teach, which is the connection between them.